`Connection lost while your computer was asleep` is the retry label Claude Code shows, once the label names the specific reason, for a connection broken by the computer going to sleep. Claude Code retries such a break at the same points as a dropped connection: before any part of the response is complete, and after thinking finishes but before text or a tool call starts. If the turn ends at that second point, the message is `Your computer went to sleep before a response was produced`.